An organization that restricts Claude's PR Steward to specific pull request authors has one more step when enabling it for a bot: the bot's login, for example `renovate[bot]`, must join the listed users, in addition to appearing in `.claude/skills/steward/SKILL.md`. An Owner or a holder of the Claude Ship Admin permission handles this on the **Claude Ship** page, below the **Steward** switch. It applies when **Listed users only** is the value of **Runs for**.